# `registerAppTool` and `_meta.ui.resourceUri`

`registerAppTool(server, 'roll_dice', config, handler)` registers a tool that is linked to an MCP App, which is interactive UI that an MCP server renders inside a Claude conversation. The helper comes from the JavaScript package `@modelcontextprotocol/ext-apps/server` (1.x) and replaces `server.registerTool(`. Its config holds `title`, `description` and `inputSchema` plus `_meta: { ui: { resourceUri: DICE_UI } }`, which tells the host which resource renders the tool. `DICE_UI` is `'ui://quickstart/dice'`, `z` comes from `zod`, and `handler` stands for the tool's async function.

```js
registerAppTool(
  server,
  'roll_dice',
  {
    title: 'Roll dice',
    description: 'Roll `count` dice with `sides` sides each. Returns each roll and the total.',
    inputSchema: {
      sides: z.number().int().min(2).max(100).describe('Number of sides per die (2-100)'),
      count: z.number().int().min(1).max(10).default(1).describe('How many dice to roll (1-10)'),
    },
    _meta: { ui: { resourceUri: DICE_UI } },
  },
  handler,
);
```